# Checklist: Closing Out a Managed Agents Pilot

When a pilot on Claude Managed Agents ends, its sessions do not disappear on their own. Work through these items before the team moves on.

1. **Record what the pilot ran on.** Managed Agents is in beta, with the beta header `managed-agents-2026-04-01`. Four platforms offer it, each in beta: the Claude API, Amazon Bedrock, Claude Platform on AWS, and Claude Models on Google Cloud (Anthropic managed).

2. **Assume the transcripts still exist.** A session is a stateful resource, and its transcript persists until you delete it. Zero data retention (ZDR) does not change this for most deployments, since Managed Agents is not eligible for ZDR. The only exception is self-hosted Managed Agents under Legacy ZDR.

3. **Consider what the transcripts may show.** An agent can place any data it was allowed to read into its own reply or into tool output, even when the security settings were applied. Those settings lower risk without eliminating it.

4. **Review who can reach the history.** Session history is stored on Anthropic's servers. It is limited by the API keys for the workspace and by the Developer and Admin roles in the Claude Console, so check which keys exist and who holds those roles.

5. **Delete the sessions you no longer need.** Deletion is the third limit on session history, and it ends storage of that history on Anthropic's servers.

6. **Carry one rule into the production design.** If some data must never leave the sandbox (the place where `bash` and file tools run), do not put it there in the first place.